**New tab or page refresh: two ways a Zoom Cobrowse SDK session continues**

A Zoom Cobrowse SDK session begins on the customer's page. The CDN script loads `ZoomCobrowseSDK`, the page runs `ZoomCobrowseSDK.init(settings, callback)`, and a role_type=1 JWT from the developer's server goes into `session.start({ sdkToken })`. The zoom-cobrowse-sdk skill in the partner-built Zoom plugin (GitHub repository anthropics/knowledge-work-plugins) covers two things a customer may do afterwards, each with its own mechanism.

| | Customer opens new tabs | Customer refreshes the page |
|---|---|---|
| Feature | Multi-tab session persistence | Session recovery (auto-reconnect) |
| Where it is handled | The settings object | The `init` callback |
| Result | The session continues | The previous session is rejoined if recoverable |

Multi-tab persistence is a matter of configuration. `stateCookieKey` is the cookie key (base64 encoded).

```javascript
const settings = {
  multiTabSessionPersistence: {
    enable: true,
    stateCookieKey: '$$ZCB_SESSION$$'
  }
};
```

Recovery after a refresh takes a branch in code. The callback asks for the session's status and chooses between rejoining and starting again.

```javascript
ZoomCobrowseSDK.init(settings, function({ success, session, error }) {
  if (success) {
    const sessionInfo = session.getSessionInfo();
    if (sessionInfo.sessionStatus === 'session_recoverable') {
      session.join();
    } else {
      session.start({ sdkToken });
    }
  }
});
```

The recovery window is 2 minutes, after which the session ends. The skill also says that third-party cookies must be enabled for refresh reconnection to work. Apart from such timeouts, the customer flow finishes with `session.end()` or with the agent leaving.